**testing-strategy: data pipelines**

The testing-strategy skill, part of Anthropic's Engineering plugin, treats data pipelines as one of four component types with their own testing recommendations; the others are API endpoints, frontend and infrastructure. For pipelines it names three items: input validation, transformation correctness and idempotency tests. An idempotency test checks that repeating an operation gives the same result as running it once. The skill's wording for the entry is "Input validation, transformation correctness, idempotency tests".